**Design note: a travel-planning assistant on Claude Platform**

The assistant builds itineraries from live web information and from the company's own destination guides, and it returns data that the booking page can render.

**Live information.** Opening hours and events change, so the assistant uses the web search tool, a server tool through which Claude searches the web for current information. When a traveler pastes a link to a timetable, the web fetch tool, also a server tool, retrieves the full content of that web page or PDF. Web domain restrictions apply to both tools, and we keep a list of allowed domains; a list of blocked domains is the other option. Dynamic filtering has Claude write and run code that trims search results or fetched content before they enter the context window.

**Our own guides.** Passages from our guide index are passed as search results, content blocks that carry a source and a title. Claude can cite them just as it cites web search results.

**Booking tools.** The catalog of booking tools is large. The tool search tool lets Claude search that catalog and load only the definitions it needs. Despite the similar name, it has no connection to search result blocks.

**Output shape.** The final itinerary uses structured outputs, so the response follows our JSON schema. In the Messages API, strict tool use keeps booking inputs within each tool's JSON Schema, and forced tool use makes Claude call a specific tool where a direct answer is unwanted.

**Pacing.** A task budget tells Claude how many tokens it has for the whole agentic loop, letting it plan and finish in time. It is not a dollar cap. A hard limit in US dollars on one session, measured at public list prices, is a session budget.